Two freelance clients send the same developer similar briefs: "show us how our people use Claude." The first, a podcast hosting startup, builds on the Claude Platform and wants to see each programmer's coding output day by day. The second, a nonprofit food bank on Claude Enterprise, wants to know how widely staff have adopted Claude and what it costs.

Each brief maps to its own API, chosen by the Claude product that the organization manages. The startup needs the Claude Code Analytics API, part of the Admin API, which reports daily Claude Code productivity metrics for each user and takes a Console Admin API key. The food bank needs the Claude Enterprise Analytics API, which covers organization-wide engagement, adoption, and cost data across chat, projects, Claude Code, and other Claude products, and takes an Analytics API key created in claude.ai.